# Worked example: staging an Inference hooks rollout

An Owner at a Claude Enterprise organization is bringing up Inference hooks, which hold content until the organization's AI security server returns an allow or deny verdict.

**Starting point.** After she first saves the endpoint, **Mode** reads **Allow the request** and the prompt timeout is 5,000ms. She selects **Block the request**, which is stored on selection. She also types 3,000 as the timeout, and that edit needs a click on **Save changes**.

**What gets sent.** She leaves two defaults on. **Check prompts and tool calls** sends each prompt. **Validate tool calls** sends the tool calls in each of Claude's responses and waits for a verdict before they run. Had she disabled the first switch, the second would show as off and be locked. Her server sees no member traffic yet, because neither switch sends anything until **Enforce verdicts** is on.

**Sampling.** Under **Rollout**, she sets **Requests inspected (%)** to 20. The range is 0, meaning inspection is off, to 100, meaning everything is inspected. She turns on **Enforce verdicts**, confirms, and waits about a minute for every Anthropic server to receive the change. Requests in flight complete under the earlier setting.

**What she observes.** One conversation appears in the server's records for some turns and not others, since each request rolls once for its whole conversation turn. Unsampled requests proceed without inspection even though she chose **Block the request**, and the same would hold for unsampled files.

**Pausing.** A rule misfires, so she turns **Enforce verdicts** off. All checks stop within about a minute and her configuration is kept. After fixing the rule she re-enables enforcement and raises the percentage to 100. Later edits to the check switches and their values also take about a minute to spread.